# scan-plugins: questions from marketplace maintainers

**What is it?**
scan-plugins is a composite GitHub Action at `.github/actions/scan-plugins` in anthropics/claude-plugins-community. It gives changed external marketplace entries a Claude-based policy and safety scan, and it accompanies the validate-plugins and bump-plugin-shas actions.

**Which entries does it scan?**
Normally, the external entries that changed compared with `base-ref`. Setting `scan-all-external: true` widens the targets to all external entries.

**Does the review check out third-party code?**
No. The action fetches each entry's pinned SHA into an isolated temp dir and reads the files for the review from git objects. The fetch follows the SSRF allowlist, quoting and `--` discipline that validate-plugins uses.

**Why is the bundled prompt so short?**
`policy/prompt.md` is minimal by intent. It asks for a pass/fail verdict, citing the public Software Directory Policy and Acceptable Use Policy, and lists no detection heuristics. The action's README says organizations should maintain a more detailed prompt privately, which keeps detection logic and regression fixtures from being published with the deployed scanner. That prompt is passed as an input, for example `policy-prompt: .github/policy/prompt.md`.

**May a pull request supply the prompt used to review it?**
It should not. The `policy-prompt` file should come from a trusted ref, not from the change under review.

**Can an MCP server with a floating package spec be excepted?**
Yes. The action's static pin check, which flags such servers, accepts package-grained waivers from a repo-local file named in the `launch-shape-waivers` input; `action.yml` describes the line format. Partial coverage is not enough. Unless every floating spec of the entry matches an adjudicated prefix, the finding stands.